**When a share canvas subscription fails in the Zoom Video SDK for Windows, I assume I get a failure reason just as I do for a video canvas. Is that so?**

It isn't. Only the video callback carries a reason. On `IZoomVideoSDKDelegate`, the SDK's callback interface, `onVideoCanvasSubscribeFail` starts with `ZoomVideoSDKSubscribeFailReason fail_reason` and then passes the user and a `void* handle`. `onShareCanvasSubscribeFail` has no reason parameter: it passes the user, the handle and an `IZoomVideoSDKShareAction*`. The Windows API reference in the partner-built Zoom plugin of Anthropic's knowledge-work-plugins repository gives these signatures:

```cpp
virtual void onVideoCanvasSubscribeFail(ZoomVideoSDKSubscribeFailReason fail_reason,
                                       IZoomVideoSDKUser* pUser, void* handle) = 0;
virtual void onShareCanvasSubscribeFail(IZoomVideoSDKUser* pUser, void* handle,
                                       IZoomVideoSDKShareAction* pShareAction) = 0;
```